Kwame handles technology purchasing for an engineering firm that already runs its systems with one large cloud vendor. He asks whether staff must sign up with Anthropic directly or can reach Claude through the vendor the firm already uses.

Both routes exist, according to Anthropic's Claude product overview. Under cloud providers, it says an organization can use a Claude account or its own cloud provider. Three platforms are named for the second route: Amazon Bedrock, Gemini Enterprise Agent Platform and Microsoft Foundry.

Kwame's next step is to compare the firm's vendor with those three names. If the firm uses one of them, it can access Claude there. Using a Claude account is the other option.